**I never told self-hosted Claude Managed Agents which HashiCorp Vault path to use. Where will it look?**

It uses `secret`, the default of `secret_store.mount` (`CMA_SECRET_STORE__MOUNT`), which is the path of the KV version 2 secrets engine. Change it if your engine is mounted elsewhere.

The other connection settings have no default. `secret_store.address` (`CMA_SECRET_STORE__ADDRESS`) is required and takes Vault's `https://` URL. `secret_store.namespace` names the Vault Enterprise namespace that holds the mount and the login method. `secret_store.ca_cert_file` points to a PEM file with the certificate authority that signed Vault's certificate.

All of these apply only with `secret_store.type: hashicorp_vault`. You also need a `secret_store.prefix` ending in `/` and exactly one login method: `token_file`, `kubernetes`, or `approle`.